**Narrowing which sites an agent searches**

A gardening-advice app runs its agent's sandbox on the company's own servers. The agent keeps pulling pages from a few low-quality forums, and the developer wants searches and fetches kept to horticultural sites she trusts.

In Claude Managed Agents (beta), `web_search` and `web_fetch` run on Anthropic's servers, and a self-hosted environment places no limit on them. The same holds for a cloud environment with `unrestricted` networking.

The control she needs sits on the tool. Setting `allowed_domains` or `blocked_domains` on the tool's entry in the agent toolset restricts it further. For her app, `allowed_domains` suits a list of trusted sites, and `blocked_domains` suits shutting out the forums. Java and PHP spell these fields `allowedDomains` and `blockedDomains`, while C# and Go use `AllowedDomains` and `BlockedDomains`.